A professor reading a clinic student's case memo meets the recommendation before the issues when the memo follows the layout used by `/legal-clinic:memo`:

```markdown
## Bottom line

[Take the case / Decline because X / Need more info on Y — next step is Z]
```

The numbered Issues Presented come next, then a Rule, Application and Conclusion block repeated per issue, then Strengths, Weaknesses, Open Questions and the Research gaps summary. This sequence is the Case Analysis Memo template in the legal-clinic plugin of Anthropic's claude-for-legal GitHub repository.